A nurse reviewer is looking at a flagged claim and asks where the tool learned which diagnoses Medicare coverage rules pair with a given procedure.

In the fraud-detection skill from anthropics/healthcare, that knowledge belongs to detector D4. It uses the Medicare Coverage Database's coverage Articles, LCDs and NCDs (local and national coverage determinations), loaded into the tables `article_x_*`, `lcd*` and `ncd_*`. These map HCPCS procedure codes to ICD-10 diagnosis codes.

The data comes from three exports on downloads.cms.gov, named `current_article`, `all_lcd` and `ncd`:

```
downloads.cms.gov/medicare-coverage-database/downloads/exports/{current_article,all_lcd,ncd}.zip
```

Each export is zip-in-zip, an archive nested inside another archive, and the skill handles them under the fetch kind `mcd-coverage`. Their cadence is rolling, unlike the quarterly NCCI edit files.